**Fewer prompts from a Microsoft 365 server that the company hosts**

An executive assistant has Claude prepare a morning summary and is tired of approving every read of the calendar and inbox. Her company hosts its own Microsoft 365 server for its third-party (3P) deployment of Claude Desktop.

The name of the server's entry matters. Claude Desktop v20.12914.0 (2026-12-31) changed self-hosted Microsoft 365 servers: in chats and tasks, Claude reads mail, calendars, Teams chats, and files without asking if the `managedMcpServers` entry is named Microsoft 365 or `m365`. Variants with `-`, `_`, or other capitals count too, such as `microsoft-365` or `M365`. Her administrator can check whether the entry's name matches.

An administrator whose entry matches and who prefers that Claude ask sets those reading tools to `ask` in `toolPolicy`.